# Troubleshooting: four surprises after a Claude Haiku 3.5 agent switches to Claude Haiku 5.5

The entries cover Messages API agents built for Claude Haiku 3.5 or Claude Haiku 3 and now calling `claude-haiku-5-5`.

**A tool argument looks right in the log, but an equality test fails.**
Look for a newline at the end of the value. Claude 4.5 and later models, Claude Haiku 5.5 included, keep trailing newlines in the string parameters of tool calls. Allow for them wherever the match is exact, as this Python helper does:

```python
def same_value(param, expected):
    return param.rstrip("\n") == expected
```

**File edits don't reach the handler, or the undo branch is never used.**
The text editor version to adopt is `text_editor_20250728`, and its tool name is `str_replace_based_edit_tool`. Confirm that the dispatcher matches that name. This version has no `undo_edit` command, so logic that depended on it needs rework.

**Responses fall into the "unknown" branch of the stop reason switch.**
The `stop_reason` field tells your code why a response ended. Two values need handling after this migration:

```python
ADDED_STOP_REASONS = {"refusal", "model_context_window_exceeded"}
```

Give each one its own branch.

**Answers are shorter and blunter than the old ones, or skip things the prompt only implied.**
Claude 4 and later models have a more concise, direct communication style and need explicit direction. Reread each prompt written for the older model and state what you want, using Anthropic's guides Prompting Claude Haiku 5.5 and Prompting best practices as the yardstick.